`outputSchema` is an optional JSON Schema in a Model Context Protocol (MCP) tool definition, used to validate the tool's structured results, which arrive in `structuredContent`. Specification version 2026-07-28 sets two rules once a tool provides it. Servers MUST return structured results that conform to the schema. Clients SHOULD validate structured results against it.

```json
"outputSchema": {
  "type": "object",
  "properties": {
    "temperature": { "type": "number", "description": "Temperature in celsius" }
  },
  "required": ["temperature"]
}
```